**Q: Now that a Claude Haiku 5.5 worker exists, I'm about to delete the `self` entry from my Claude Managed Agents coordinator, since it has to be one or the other. Right?**

Keep it, because no such choice is forced. In Claude Managed Agents (beta), the low-cost worker is created as its own agent and then listed next to `{"type": "self"}` in the roster, the list of agents the coordinator can delegate to. In Python, with `worker` holding the created Haiku agent:

```python
multiagent={"type": "multiagent_20261001",
            "subagents": {"type": "enabled",
                          "predefined_agents": [worker.id, {"type": "self"}]},
            "workflows": {"type": "enabled"}}
```

The coordinator's `system` prompt can then send reading-heavy questions to the worker and reserve a copy of itself for a sub-analysis that needs its full capability.